**The `labels` tool in a Claude Approvals classifier**

Listing `labels` under `tools` in a classifier's `def.yml` lets a run add labels that the repository already has and remove the ones it added. The limit is 8 labels, and none whose name starts with `approvals:` or `claude-`. Don't grant `labels` where a label gates a merge, a deploy, or a workflow, because the label is real. Once a maintainer vouches for a fork's commit, for example, the pull request's text could steer a run into adding a `safe-to-test` label that starts a workflow with your secrets. Claude Approvals is in public beta for Team and Enterprise plans.

```yaml
tools: [labels]
```